**Questions and answers on project document responses in the Claude Compliance API**

*Which response says what project a document belongs to?*
The `DocumentMetadataResponse` object does, in `claude_project_id`. It is the object for `GET /v1/compliance/apps/projects/documents/{document_id}/metadata`, and its full set of fields is `id`, `claude_project_id`, `created_at`, `filename`, `md5`, `mime_type`, `size_bytes` and `user`.

*What exactly does `md5` hash?*
It is the MD5 of the document content in UTF-8 encoding, expressed as lowercase hex. The hash corresponds to the `content` field returned by the sibling content endpoint, which is the same path without `/metadata`.

*Why is `user` sometimes null?*
The `user` field identifies the document's creator through an `id`, which is a tagged ID, and an `email_address`. It is null in two situations: the creator's account has been deleted, or the creator is no longer a member of an organization the key may read. The same rule applies in `DocumentMetadataResponse` and in `DocumentRetrieveResponse`, the object that carries the document's text.

*What confirms that a deletion happened?*
Deleting a project document returns a `DocumentDeleteResponse`. Its `type` is the constant string `"claude_project_document_deleted"`, and `claude_project_document_id` gives the ID of the document that was removed.

*The delete response has both `id` and `claude_project_document_id`. Which one should a client read?*
A client should read `claude_project_document_id`. The `id` field of `DocumentDeleteResponse` is deprecated, although it always holds the same value.